Will renewing the server certificate through the `setup` service repeat its `init` step? In a programmatic-access Docker Compose deployment of MCP tunnels on Claude Platform (research preview), it won't. When you type `docker compose run --rm setup renew-cert --output=dir:/data`, the container executes `/setup renew-cert --output=dir:/data`. The reason lies in two service settings: your arguments take the place of `command`, where the `init` arguments live, while `entrypoint` stays as configured.